A developer building a warehouse inventory agent prints the environment inside his per-job launch script. The session and job identifiers are there, but the variable for the job's secret is empty, and he suspects a bug.

This is expected in self-hosted Claude Managed Agents (beta). A work item is an entry that a worker claims from the environment's queue, and `ANTHROPIC_WORK_SECRET` holds that work item's secret for its session. The poller, `ant beta:worker poll`, does not set this variable. Setting it is your job.

The confusion comes from its neighbors. For a script named with `--on-work`, the poller does set `ANTHROPIC_SESSION_ID` and `ANTHROPIC_WORK_ID`, and it passes on `ANTHROPIC_ENVIRONMENT_ID` and `ANTHROPIC_ENVIRONMENT_KEY`. `ANTHROPIC_WORK_SECRET` is outside that group, so the developer has to set it himself.